**Testing a second turn on a self-hosted environment**

A smoke test of a Claude Code runner image covers more than the first prompt: it also sends another message to the session that is already running and confirms the send succeeded. Success shows up as `ok` being `true` in the JSON output, which `jq -e` verifies. The send itself uses the `--cloud` flag with the session's ID.

```bash
followup_json=$(claude -p "$TURN2" --cloud "$SESSION_ID" --output-format json < /dev/null)
jq -e '.ok == true' <<<"$followup_json"
```

Claude's reply is read separately, from the file that the runner's Stop hook writes. This applies to self-hosted environments (Team and Enterprise, public beta).